# Troubleshooting: a Monitor watch stopped sooner than expected

**Applies to:** the `Monitor` tool in the Claude Agent SDK for Python. Monitor runs one background source, given as exactly one of `command` (a shell script) or `ws` (a WebSocket), and pushes each event to Claude so that Claude does not have to poll.

**Symptom:** Claude stops receiving events while you still expected the watch to be running.

**Check 1: did the script exit?** With a `command` source, each stdout line is an event and the script's exit ends the watch. A script that prints three lines and returns produces three events and nothing more. If the command did not run at all, review your permission rules, because Monitor commands follow the same ones as `Bash`.

**Check 2: was `timeout_ms` left out?** The deadline then defaults to 300000 milliseconds, which is five minutes.

**Check 3: was `timeout_ms` set above 1800000?** The input allows up to 3600000, but the effective deadline tops out at 1800000. Asking for an hour gets you at most half an hour.

```python
{
    "command": "./watch_tests.sh",
    "description": "Test watcher",  # short text shown in notifications
    "timeout_ms": 3600000,
}
```

**How to confirm:** look at the tool's output, where `timeoutMs` reports the effective deadline in milliseconds.

```python
{
    "taskId": str,     # ID of the background monitor task
    "timeoutMs": int,
    "persistent": bool | None,
    "keptInSandboxByCheck": bool | None,
}
```

Use `taskId` to identify which background monitor task the deadline belongs to. The value of `persistent` is False, since every watch has a deadline, so no watch runs indefinitely.